The build errors guide for the Zoom Video SDK for Windows, part of the partner-built Zoom plugin in anthropics/knowledge-work-plugins, closes with a four-step summary. First, include `<windows.h>`, then `<cstdint>`, then the SDK headers. Second, link `sdk.lib`. Third, copy the DLLs to the output directory. Fourth, implement all 80+ delegate methods, meaning the methods of the `IZoomVideoSDKDelegate` class.

```cpp
#include <windows.h>
#include <cstdint>
#include "zoom_video_sdk_api.h"
```